**Why "don't ask again" is sometimes missing in Claude Code**

When Claude Code cannot fully display the contents of a request, it holds back the "don't ask again" choice. When the choice does appear, both it and the text on screen correspond to what the grant would actually cover. These two behaviors came from an improvement to permission dialogs that shipped in Claude Code 2.1.235 on August 18, 2026.